**Q: Total beginner here. If I run `/debug-zoom` from the Zoom plugin, what is Claude going to ask me for? I'd like to have it ready.**

Once the failing layer has been identified, the `/debug-zoom` skill in the partner-built Zoom plugin instructs Claude to ask for "the minimum missing evidence." The skill lists five kinds: the exact error, the platform, the request/response, the event payload, or the code path. Because the instruction is to ask only for the minimum that is missing, you are not expected to supply all five every time. A sensible preparation is to copy the error text word for word, note which platform you are on, and keep the failing request and response, event payload, or relevant code within reach. This is step two of the skill's five-step workflow.